Should an outdated sandbox configuration be frozen or removed? Claude Managed Agents (beta) supports either choice for an environment, the resource that defines where an agent's sessions run. Freezing it in a read-only state that accepts no new sessions is called archiving, done in the Python SDK like this:

```python
client.beta.environments.archive(environment.id)
```

Removing it is deletion, which uses a different method on the same ID:

```python
client.beta.environments.delete(environment.id)
```